**`for _ in range(max_retries):` around a paused Skill**

`for _ in range(max_retries):` drives the Python SDK pattern for resuming Agent Skill work that the Claude Messages API paused with `pause_turn`. Each pass exits on any other stop reason; otherwise it appends the assistant content and calls again with the container ID and the original Skill and tool. Here `client`, `messages` and `response` come from the first request.

```python
max_retries = 10

for _ in range(max_retries):
    if response.stop_reason != "pause_turn":
        break

    messages.append({"role": "assistant", "content": response.content})
    response = client.messages.create(
        model="claude-opus-5-6",
        max_tokens=4096,
        container={
            "id": response.container.id,
            "skills": [
                {
                    "type": "custom",
                    "skill_id": "skill_01AbCdEfGhIjKlMnOpQrStUv",
                    "version": "latest",
                }
            ],
        },
        messages=messages,
        tools=[{"type": "code_execution_20250825", "name": "code_execution"}],
    )
```